**Questions from a team that uses Claude through Slack**

Claude Tag is the label the Claude Code changelog gives to Claude's Slack features, and Claude Code cloud sessions can be started from Slack. These answers reflect the releases of September 24 and 25, 2026.

**We are connecting a new Slack workspace. Will it stay on today's default model?**
No. Claude Code 2.1.282 (September 24, 2026) changed Claude Tag so that a newly connected workspace tracks whatever the current default model is. The earlier behavior was to hold on to the model that happened to be the default on the day of connection. The change was described for newly connected workspaces.

**A cloud session we started from Slack has our fork attached. Can the upstream project join it?**
Yes. Version 2.1.282 added attaching a repository that belongs to a different GitHub owner to a running cloud session that already had a repository. A fork's upstream was the example given, and Slack-started sessions were explicitly covered.

**One of us wants to add a partner's private repository to a running cloud session but cannot push to it. What happens?**
Claude Code 2.1.283 (September 25, 2026) improved that situation. When the person's GitHub account could read a private repository without having push access, the repository attached to the session for reading.

**Which release matters for which need?**
Model selection in new workspaces and cross-owner attachment both arrived in 2.1.282. Read-only attachment of private repositories followed one day later in 2.1.283.